**Q: Code Mode in Claude Desktop 18.57950.1: who got it, and how do I block it?**

Claude Desktop v18.57950.1 (2026-12-08) added Code Mode, an experimental feature, in its third-party (3P) changes. It reached local Code sessions and Linux and Mac SSH hosts on Bedrock, Vertex AI or Foundry, for people who turn it on in `settings.json`. Installs configured by a device profile or a server didn't get it in that version. To keep it off elsewhere, add `REPL` to `disabledBuiltinTools`.

Version 19.9903.0 (2026-12-10) then added it to installs that you manage, again for people who turn it on in `settings.json`, if `coworkEgressAllowedHosts` is `*` and you don't limit folders or built-in tools. The same `REPL` entry keeps it off there.